Claude Code's `Diff is too large for ultrareview` message lists the limits in effect, your diff's size, and the files with the most changed lines. Before v2.1.216 it showed only raw diff statistics. Pull request reviews have the same limits; that message begins `PR #<N> is too large for ultrareview` and gives the PR's file and line counts. This example shows limits of 500 files and 8,000 lines:

```text
Diff is too large for ultrareview: 812 files, 96,410 lines changed (limits: 500 files, 8,000 lines). Largest files: package-lock.json (41,904 lines), dist/bundle.js (18,210 lines), src/generated/api.ts (9,876 lines). Pass a closer base branch (`/code-review ultra <branch>`) to narrow the scope, or split the change.
```